The 2026 State of AI Agents Report, a guide on claude.com, asked, "How optimistic are you about the role AI agents will play at your organization in 2026?" The reported results cover decision makers at director level or above who use only off-the-shelf AI agents. Within that group, 54% answered very optimistic and 42% answered somewhat optimistic. The remaining three responses, neutral, somewhat pessimistic and "too early to say," each drew 1% of respondents.